If a response contains no text block, there is no JSON string to parse, and C# code should skip deserialization. Anthropic's C# SDK example for Claude structured outputs (schema-conforming JSON responses) with a raw schema handles that case in a single condition over `response.Content`:

```csharp
if (response.Content.Select(block => block.Value).OfType<TextBlock>().FirstOrDefault() is { } textBlock)
{
    var result = JsonSerializer.Deserialize<JsonElement>(textBlock.Text);
}
```

The body runs, and a `JsonElement` is produced, only after a block has been bound to `textBlock`. The check combines `OfType<TextBlock>()`, `FirstOrDefault()` and the `is { }` pattern.